A community college instructor preparing a lesson on model tuning has just linked Claude to her dataset and training account. The chat box is empty, and she is unsure how to phrase a first request.

The Claude marketplace listing for the Adaption plugin, which lets users prepare training data and fine-tune models from a conversation, offers example prompts in ordinary language:

- "List my Adaption datasets"
- "Import this Hugging Face dataset and adapt it for fine-tuning"
- "Start fine-tuning on my adapted dataset and pick a suitable base model"

Taken in that order, they move from seeing what is in the account, to bringing data in and adapting it, to training on the adapted data. The second and third involve adaptation and training, which spend credits. Both support an estimate mode, so Claude can show her the cost before anything launches.